A library's catalog-enrichment script needs Claude Haiku 4.5 on Amazon Bedrock. The volunteer maintaining it put `anthropic.` in front of the Claude API name and wonders whether that is enough.

Two pieces are still missing. On the `bedrock-runtime` endpoint, models from before the Claude 4.6 generation have dated IDs that end in `-v1:0`:

```text
anthropic.claude-{name}-{major}-{minor}-{YYYYMMDD}-v1:0
```

Filled in for this model, the ID is `anthropic.claude-haiku-4-5-20251001-v1:0`.

The second piece is an inference profile prefix, a short segment such as `global.` or `us.` that is added to the front of the ID in order to call the model. Details are under API model IDs on the Amazon Bedrock (`bedrock-runtime`) page.

This format belongs to `bedrock-runtime`. Amazon Bedrock's `bedrock-mantle` lists these earlier models by an ID that has no date.